**Finding the text Claude typed into a simulated app**

A QA engineer named Tomás is chasing a form bug that appeared while Claude drove the iOS Simulator in Claude Desktop. His logs show the simulator actions, but he can't find the exact string that Claude entered.

He is reading Claude Code's OpenTelemetry event `claude_code.host.mobile_simulator.action` (Claude Code v2.1.213 or later). The attributes that Claude Desktop supplies to it have keys starting with `sdk_host.`, and their values are strings. They appear whether or not `OTEL_LOG_TOOL_DETAILS` is set.

The tool's arguments are in a separate event, the tool result event, once this variable is set:

```bash
export OTEL_LOG_TOOL_DETAILS=1
```

With the value `1`, the tool result event includes arguments such as typed text and unredacted URLs. Tomás sets it and looks for the string in that event.